Suppose one turn of desktop control on the Claude API holds four calls: `left_click`, `type`, `zoom` and `screenshot`. The following `user` message must then hold four `tool_result` blocks. The first two can simply say `OK`, while the last two carry images, as those are the only members that need one. All four include this field:

```json
"toolset_name": "computer"
```

These are the reply rules of the computer toolset, `computer_toolset_20260801`, the current request shape for computer use.